A freelance IT technician looks after the computers of a neighbourhood sports club. The club secretary wants to add a graphing plugin to Claude, and the technician keeps a simple inventory of what each tool contains and which outside addresses it connects to. He needs those two details for his list.

The plugin in question is Graph Maker by Pagespool, and its Claude marketplace listing gives both under the heading "What's included." There are two components. The first is Pagespool for Chart.js, which the listing marks as connecting to `api.pagespool.com`. The second is `graph-maker`, described as being for use when someone has numbers and wants to see them as a graph or a chart.

His inventory entry for Graph Maker therefore has two rows, Pagespool for Chart.js and `graph-maker`, with the address `api.pagespool.com` recorded against the first.